# How to dictate a brain dump into a new Claude whiteboard

Claude Whiteboards (beta, on Pro, Max, Ultra, Team, and Enterprise plans) is a shared board where Claude organizes your ideas visually. These steps start a board from the Artifacts tab and fill it by voice.

1. Go to the Artifacts tab. If you have the new look, open "Library," click "New," and select "More."
2. Select the Whiteboards tile, which is labeled "Whiteboard."
3. Select the microphone next to the send button in the chat box. You can also skip dictation and type a description of what you want to work through.
4. Say what's on your mind, such as a plan, a list of options, or a messy process.
5. Stop dictating by selecting the microphone again or pressing Escape. Your words stay in the chat box.
6. Select the send button or press Return to send the words to Claude.

## What Claude does with it

From a dictated brain dump, Claude groups related ideas, puts steps in order, and connects the ones that depend on each other. The sorting happens on the board, so what you say can start out untidy.

## Check your language first

Dictation follows your browser's language. It works in Amharic, Chinese (Simplified), Czech, Danish, Dutch, English, French, German, Greek, Hebrew, Hindi, Indonesian, Italian, Japanese, Korean, Norwegian, Polish, Portuguese, Russian, Spanish, Swahili, Swedish, Thai, Turkish, and Ukrainian.